Seeing which threads a Claude Managed Agents (beta) multiagent session has, inspecting one, or archiving one each takes a single HTTP request. Here `{sid}` is the session id and `{tid}` is the id of a thread, the separate event stream an agent runs in.

```http
GET /v1/sessions/{sid}/threads
GET /v1/sessions/{sid}/threads/{tid}
POST /v1/sessions/{sid}/threads/{tid}/archive
```

The Python SDK equivalents, in the same order, are `.list(session_id)`, `.retrieve(thread_id, session_id=...)` and `.archive(thread_id, session_id=...)`, all called on `client.beta.sessions.threads`.